Reorganizing a memory store in light of past sessions is handled on the Claude API by a job that runs asynchronously. The job takes in the store along with those sessions, and its output is a reorganized version of the same store. Such a job is called a dream, it appears in responses as a `BetaDream` object, and it is part of the research-preview Dreams API.